**Q: I got the Claude Cookbook's research agent running in Jupyter and love it, but do I have to copy all those notebook cells to use it in my own code?**

You don't. The Cookbook packages this Claude Agent SDK research agent as a reusable module, `research_agent/agent.py`, which works in any Python script. Import `send_query()`, the main entry point for research queries, and await it:

```python
from research_agent.agent import send_query

result = await send_query("What is the Claude Code SDK? Only do one websearch and be concise")
```

The module does three jobs automatically: it displays the agent's activity during execution, resets context for new conversations, and renders the final response as styled HTML.